**SSH links and the confirmation step**

An SSH link is a `claude://code/new` link with an `ssh_host` parameter, which opens Claude Desktop's page for starting a Claude Code session on a remote host. Anyone can write one, so Desktop restricts what the link can do by itself. One restriction is confirmation: Desktop asks the user to confirm before it selects the SSH connection. It also leaves any prefilled prompt unsent. SSH links require Claude Desktop v2.110.0 or later.